**Observability note: logging on-demand compaction calls**

On-demand compaction is a beta feature (`compact-2026-09-04`) in which a request with `"compaction": {"type": "summarize"}` returns a conversation summary. A logger written for ordinary replies can misreport these calls, so it needs its own handling.

**Labeling the call.** Use `stop_reason`, whose value is `"compaction"`. Expect exactly one content block, of type `compaction`. A check that alerts on missing reply text should skip these responses, since they contain neither a reply nor thinking.

**Recording tokens.** Anthropic's sample response, from `claude-opus-5-6`, reports usage like this:

```json
"usage": {
  "input_tokens": 0,
  "output_tokens": 0,
  "iterations": [{ "type": "compaction", "input_tokens": 144, "output_tokens": 276 }]
}
```

A logger that read only the two top-level counters would record zero for that call. The 144 input tokens and 276 output tokens of the summarization are in the `iterations` entry whose type is `compaction`.

**Timing a stream.** A metric that waits for the first `content_block_delta` never fires, because a streamed compaction response has no such events. The full block rides on one `content_block_start`, and `content_block_stop` follows. The stream may also carry `ping` events ahead of that pair or between the two.

**Tagging the platform.** Calls can originate from any platform with the beta: the Claude API, Microsoft Foundry, Claude Platform on AWS, Amazon Bedrock, or Claude Models on Google Cloud (Google managed or Anthropic managed). For `bedrock-runtime`, look for the beta in the InvokeModel request body when auditing what was sent.